**How is Claude Duet different from just chatting with Claude? My coworker keeps calling it "proactive."**

The difference is in who starts the work and what happens once you leave. Working with Claude usually begins when you find time to ask a question or kick off a task, but new work keeps arriving while you're busy. Claude Duet, a proactive agent, helps at both ends of that gap. Before you've started anything, it can notice new work or updates and take the first step. After you step away, it can coordinate what is already underway, whether you began it yourself or with Claude, and it can keep that work moving even after you close the app.